For a parking app that has Claude draft replies to customer reviews, an engineer is designing a log table. She wants columns for what Claude said, how large the exchange was and why the reply ended, and she needs to know where each value sits in the JSON that cURL returns.

A non-streaming Claude Messages API response includes all three. The `content` field is an array of typed blocks, meaning each element has a `type` such as `text`. The `usage` object holds `input_tokens` and `output_tokens`. The `stop_reason` field is at the top level of the response, outside both `content` and `usage`.

With the response saved in a shell variable, `jq` reads each part:

```bash
echo "$response" | jq -r '.content[] | select(.type == "text") | .text'
echo "$response" | jq -r '.usage.input_tokens'
echo "$response" | jq -r '.usage.output_tokens'
echo "$response" | jq -r '.stop_reason'
```